**`MCPClient` struct in the Rust MCP client**

`MCPClient` holds the state of `mcp-client-rust`, the Rust tutorial client for the Model Context Protocol (MCP), built on the `rmcp` SDK 3.4. `http` is the `reqwest::Client` for Messages API calls. `session` is the active MCP session, wrapped in an `Option`. `tools` lists the server's tools in Messages API form. `output_schemas` maps a tool name to a compiled `jsonschema` `Validator`, with an entry for each tool that declares an `outputSchema`.

```rust
struct MCPClient {
    http: reqwest::Client,
    session: Option<RunningService<RoleClient, ClientConfig>>,
    tools: Vec<ToolDefinition>,
    output_schemas: HashMap<String, Validator>,
}
```